**Turning the Excel demo agent's Python environment on and off**

*Sorry if this is basic, but I've opened the `excel-demo/agent` folder from anthropics/claude-agent-sdk-demos and there's a `.venv` directory in it. Do I need to do something with that before running the Python stuff, and how do I get out again afterwards?*

You do. `.venv` is the Excel agent's Python virtual environment, which holds `openpyxl` and `pandas`, and you have to activate it before using it. Run this from the agent folder:

```bash
# From the agent folder
source .venv/bin/activate
```

When you're finished, a single command leaves the environment:

```bash
deactivate
```